Every time his AWS sign-in lapses, Tomás, a mobile developer, quits Claude Code, signs in again from the shell and starts over. He would like to renew the credential without leaving the session he is working in.

Claude Code can do that from its login menu, provided `awsAuthRefresh` is set and the session is interactive. After seeing `AWS credentials expired or invalid`, he follows three steps:

1. Run `/login`.
2. Choose **3rd-party platform**.
3. Under **Using 3rd-party platforms**, select **Claude Platform on AWS · refresh credentials**.

This runs the same `awsAuthRefresh` command that the error message names, such as `aws sso login --profile myprofile`, with no restart of Claude Code. It is an alternative to running the command in another terminal. Without `awsAuthRefresh` set, Tomás refreshes his SSO sign-in, access keys, API key or proxy token himself.